**How compaction got quicker in Claude Code**

Skipping a draft is what sped up compaction in Claude Code on December 9, 2026. Earlier versions produced a draft first, and version 2.1.341 went straight to the summary. Three features were named as getting the direct approach: the `/rewind` command, auto-compact and the `/compact` command.